Can a declined request be resent to a model of the developer's own choosing? The builder of a board-game rules explainer on Claude Haiku 5.5 asks this after learning that Haiku 5.5 has no permitted fallback models at all.

It can. The permitted list restricts only two things on Claude Platform: entries in a `fallbacks` list and retries that redeem fallback credit with a credit token. A retry that the developer writes and sends with no token may go to any model.

Such a retry is also free to keep or remove earlier `thinking` and `redacted_thinking` blocks, which hold prior reasoning. They should stay in when the new model can read them, and some models do read Claude Haiku 5.5's blocks. After a Haiku 5.5 refusal, the retry pays the full price of writing the new model's cache.